How would an organization with its own encryption key on Claude Platform learn that some content is no longer under that key? This happens during preservation, the rare step in which Anthropic retains specific content for an investigation and re-encrypts it outside the customer-managed encryption key (CMEK) so the work does not hinge on that key. Nothing else that is retained leaves the key. The organization's record of the movement is a `cmek_preserve` event, written by Access Transparency to the Compliance API Activity Feed.